**Necessary cookies on Anthropic websites**

Necessary cookies are the category that Anthropic uses to provide the basic functionality of its Services. Examples of their jobs are authentication, security and site preferences, and the preferences they hold include the visitor's cookie opt-out preference. A visitor to an Anthropic website cannot refuse necessary cookies. The other two categories, Analytics and Marketing, are not necessary to deliver the Services.